Verity by Codacy, a Claude marketplace plugin for coding agents, uses formal verification on logic where the order of events matters, according to its listing. Payments and authentication are the examples given. The verification searches for the sequence of events that breaks the user's rule. The listing attaches a condition to blocking: only a bug that Verity reproduces on the real code blocks.